# Showing Instead of Describing: Examples in a Claude Prompt

A coworker who covers your inbox during a vacation will match your writing faster from a handful of emails you actually sent than from a paragraph describing your style. Prompts for Claude on Claude Platform work the same way. A few examples show Claude the format and tone you want, which matters most when the style is hard to put into words.

An example in a prompt is a pair. One half is a message that Claude might need to answer, and the other half is the reply you would want back.

Consider a small coffee company whose app uses Claude to draft replies to customer reviews in the voice of Sam, its roaster. The first prompt only described the style: "Write two or three short sentences of plain text, signed Sam. Keep it friendly and down to earth." For a customer who loved the Guji coffee but received a split bag, Claude's draft was friendly but longer than anything Sam would write.

The company could have kept rewording the description. Instead it left the description in place and added four of Sam's own replies, each paired with the review it answered. The next draft sounded like Sam:

```text
A split bag is on us, and I'm sorry. Glad the Guji still tasted good once you gathered it up.
Sam
```

Four pairs falls within the range in Anthropic's prompting guide, which recommends three to five examples. A single example is risky because Claude might copy it too closely.